When members turn on Chat and Cowork unified, which places Cowork's features inside claude.ai chat, the skill use recorded during that time has its own place in organization analytics. Get Skill Usage (`GET /v1/organizations/analytics/skills`), a Claude API endpoint for Claude Enterprise organizations with a `read:analytics` key, divides it into chat conversations under `chat` and Cowork sessions under `sessions`. Client code should allow for the object's absence, because it is left out wherever the unified experience isn't available. Its name is `chat_cowork_unified_metrics`.